**The `lifecycle` block on an agent-owned `anthropic_beta_memory`**

A `lifecycle` block with `ignore_changes = [content]` makes Terraform leave the content of a memory document alone. It belongs on each `anthropic_beta_memory` resource whose document is owned by a Claude Managed Agents agent. Agents edit such documents during sessions, so without the block, an Anthropic Terraform provider configuration that also manages the content can overwrite what they wrote.

```hcl
resource "anthropic_beta_memory" "customer_notes" {
  # other arguments

  lifecycle {
    ignore_changes = [content]
  }
}
```